Tobias, a translator on the Max plan, spends his working day at a laptop. A colleague mentioned a switch that lets Anthropic use spoken audio to improve Claude, so he searched the settings in his browser and then in Claude Desktop. He found nothing in either place.

The switch he wants, Allow us to use your voice data, controls sharing voice recordings with Anthropic, and sharing is currently available only on Claude for iOS and Android. The setting doesn't appear on the web or in Claude Desktop, and Anthropic doesn't keep recordings from voice mode or dictation there. To take part, Tobias uses the Claude app on his phone, where the setting is under Settings > Privacy. His Max plan qualifies, as do Free, Pro, and Ultra; Team and Enterprise plans and organizations with zero data retention (ZDR) do not.